"Make me a finance spreadsheet" is the whole prompt in Dana's first draft. She runs operations for a software reseller and has a definite layout in mind that the prompt never states.

For Claude's Excel Skill (`xlsx`, used through the beta Skills API), the Claude Cookbook notebook "Claude Skills for financial applications" (October 15, 2025) writes the prompt sheet by sheet for `claude-sonnet-5-5`. It gives the sheet count, names each sheet, lists rows or metrics, and names the formulas, formatting and chart. A shortened version:

```text
Create a financial dashboard Excel workbook with 2 sheets:
Sheet 1 - "P&L Summary":
- Add a Total column with SUM formulas
- Apply currency formatting and bold headers
- Add a simple bar chart showing quarterly revenue
Sheet 2 - "Key Metrics":
- Average Quarterly Revenue: AVERAGE formula
- Best Quarter: MAX formula to identify
Apply professional formatting with borders, bold headers, and currency formats.
```

Dana adds her own rows, such as Revenue and Net Income, under the first sheet.